# How to run a flashcard drill in the law-student plugin

The flashcards skill, invoked as `/law-student:flashcards`, belongs to the law-student plugin in Anthropic's claude-for-legal repository. Its `--drill` mode runs a study session over a subject's deck. Each card sits in one of four Leitner-style buckets that mark how well you know it: new, learning, review and mastered, in that order.

**Expect the cards in a set order.** The skill has Claude start with cards where `next_review <= today` and the bucket is not mastered. New cards you have not attempted come next. When nothing is due and nothing is new, Claude is to ask whether you want to go over mastered cards to prevent decay.

**Work through each card in five steps.**

1. Claude shows the question and waits.
2. You answer, or type "skip" or "don't know".
3. Claude shows the answer.
4. You grade yourself as `right`, `partial`, `wrong` or `don't know`.
5. The card's bucket and next review date are updated.

**Know what your grade does to the card.**

| Grade | Bucket | Next review |
|---|---|---|
| `right` | up one | +1 day new, +3 days learning, +7 days review, +21 days mastered |
| `partial` | unchanged | +1 day |
| `wrong` | down one (review → learning, learning → new, new stays new) | today +4 hours |
| `don't know` | down one | today +4 hours |

The grade in step 4 is your own, and the update in step 5 follows from it. A miss brings the card back after four hours, while the interval for a mastered card is three weeks.